**We want our integration to create a Zoom Events VOD channel and then add and remove videos in it. I assume one write scope handles both the channel and its videos?**

That's correct. The Zoom plugin's classic OAuth scopes reference in anthropics/knowledge-work-plugins describes `zoom_events_vod_channels:write` and `zoom_events_vod_channels:write:admin` as "View and manage on-demand video channels" and lists the same six APIs for each. For the video-on-demand channel itself there are Create VOD channel, Update VOD channel, Delete VOD Channel and VOD channel actions. For its contents there are Add VOD channel videos and Delete VOD channel video. Listing channels or their videos falls under the `zoom_events_vod_channels` read scopes.